**Decision guide: when the numbers in a report disagree or go missing**

The report-builder skill in Anthropic's Small Business plugin gives Claude guidance for several situations in which figures conflict or fail to appear.

**If more than one connected system reports revenue,** use only one for the revenue figure and say which one in the report. One order placed in Shopify, settled through Stripe and recorded in QuickBooks is present in three places, and a sum across them overstates revenue, sometimes by double.

**If it is unclear which system to use for what,** follow the skill's rule of thumb:

| System type | What it supplies |
|---|---|
| The books | Revenue, when connected |
| Payment processors | Fees and timing |
| Storefronts | Product-level splits |

**If a breakdown does not add up to the total,** the mismatch should be caught before delivery, because Claude is told to check the sum first. When the difference is genuine, the report states the amount and the cause:

```
Sales by location sums to USD 41,900. Total sales is USD 43,200.
The USD 1,300 gap is unallocated invoices with no location set.
```

The skill's gotchas file argues that disclosing a gap earns more trust than concealing it, and that an owner who totals the columns and gets another number loses confidence in every report that follows.

**If a figure did not come back at all,** no plausible substitute goes in its place. The gotchas file names this substitution the most serious failure in the skill. Owners act on reports and forward them, so a made-up number that seems reasonable can pass through several people before it is noticed.